**Q: We've always capped Claude's reasoning with `budgetTokens` in our Java service. After moving to a newer model, the same request comes back as a 400. Isn't that still the standard way?**

It no longer is on current models. The fixed thinking budget, written `ThinkingConfigEnabled.builder().budgetTokens(N)` in the Claude Java SDK, has been removed on Fable and Mythos 5, 5.1 and 5.2, on Opus 4.7 and later, and on Sonnet 5 and later. Sending it to any of those returns a 400. On Opus 4.6 and Sonnet 4.6 it is deprecated rather than removed.

Replace it with adaptive thinking, where Claude decides for itself when and how much to think:

```java
.thinking(ThinkingConfigAdaptive.builder().build())
```

That call goes on the `MessageCreateParams` builder in place of the budget configuration.